Users of a genealogy research tool choose their Claude model from a dropdown. The developer maintains a growing table of exceptions, because requests that compel a records search fail with a 400 error on some choices, such as Claude Fable 5.2 and Claude Opus 5.5.

One Messages API setting removes the table: `tool_choice: {"type": "auto"}`. The `tool_choice` parameter governs whether Claude calls a tool, and `auto` works on every Claude model. That includes the ones that reject the forcing types `any` and `tool`: Claude Fable 5.2 and 5.1, Mythos 5.2 and 5.1, Opus 5.6 and 5.5, and Sonnet 5.6 and 5.5. It is also the default when tools are provided, and it lets Claude think or explain before calling a tool. The trade-off is that under `auto` Claude may respond without calling any tool, so the app must handle a plain answer too.